Scrolling through her company's saved plant details, a continuous-improvement lead is trying to find where the map for the Fairview site was put. In Anthropic's claude-for-manufacturing plugin, the stored floor layout sits in the plant profile's `## Plant context` block, in a section headed `### Floor layout - <site>`. There is one such section per site, and it comes after the profile's other sections. For Fairview, the heading in the floor layout contract's worked example reads:

```
### Floor layout - Fairview
```

The section holds no rate value and no email address, and for that reason the plant setup page accepts it. That page is the one every skill brings in with `plant_setup.py find`, so the layout travels with the rest of the profile.